A product manager for a pet-adoption matching service on Claude Platform drafts an internal note: "Starting Monday, everything we have ever stored with Claude sits under our own key." The service has been live since spring, and the developer reviewing the note pauses at the word "ever."

The feature being rolled out is customer-managed encryption keys (CMEK), where Anthropic encrypts certain data at rest using a key that the company holds in AWS KMS, Google Cloud KMS, or Azure Key Vault. Its protection runs forward only. Whatever is written after the key takes effect can be protected by it; whatever was written earlier is not. The developer rewrites the note around the moment the key takes effect and states that the data written since spring, up to that moment, falls outside the new key.